**Reading a proxy log of Claude Managed Agents traffic**

The four lines below are requests that an internal tool sent to the Claude Managed Agents API, which is in beta and requires `anthropic-beta: managed-agents-2026-04-01`. IDs are shown as placeholders.

```
1  POST   /v1/environments
2  GET    /v1/environments/{environment_id}/work/stats
3  POST   /v1/sessions/{session_id}/resources/{resource_id}
4  DELETE /v1/environments/{environment_id}          204
```

**Line 1.** A `POST` to the collection path, with no ID after it, is CreateEnvironment. A `GET` on the same path would have been ListEnvironments. With an ID appended, as in `/v1/environments/{environment_id}`, `GET` means GetEnvironment and `POST` means UpdateEnvironment, so the ID is what separates a create from an update in a log.

**Line 2.** This is WorkQueueStats, which belongs to self-hosted environments. It reports the work queue's depth, pending and workers information, and the request authenticates with the `x-api-key` header.

**Line 3.** A resource is something attached to a session, such as a file. Because this `POST` ends in a `resource_id`, it is UpdateResource and changes a resource that is already attached. On that same path `GET` is GetResource, and `DELETE` is DeleteResource, which takes the resource off the session. To see everything attached, the tool would call ListResources, `GET /v1/sessions/{session_id}/resources`.

**Line 4.** DeleteEnvironment answered with status 204, which is the status this operation returns. An alert rule that treats every status other than 200 as a failure would wrongly flag this line. If the tool uses the Python or TypeScript SDK, the call behind the line is `client.beta.environments.delete`.